`url_policy` (TypeScript: `urlPolicy`) is the constructor option that sets the URL check for `navigate` calls in Claude's beta browser toolset. Its value is a function taking a `BetaURLContext` and the URL string. Raising or throwing `ToolError` with a message refuses the URL, and returning nothing allows it. In this illustrative Python check, `MyBrowser` is your driver subclass and `backend` is your automation wrapper.

```python
def url_policy(context: BetaURLContext, url: str) -> None:
    if url != "https://example.com":
        raise ToolError(f"blocked: {url} is not allowed")

with MyBrowser(backend, url_policy=url_policy) as browser:
    ...
```